A platform engineer is reviewing a sandbox image before her team adopts it. She finds two guide files in one folder and wants to know whether Anthropic wrote them or changed them, since that decides where she checks for differences.

The folder is `sandbox/openshell-skills` inside the `managed-agents/self-hosted-sandboxes/openshell-policy` quickstart of Anthropic's claude-quickstarts repository. That quickstart is a reference for limiting the network access of Claude Managed Agents sessions whose tools run in NVIDIA OpenShell sandboxes. The two files are NVIDIA OpenShell's policy advisor guide, and they are unmodified copies taken from OpenShell v0.1.2.

To compare them with the originals, she opens the OpenShell repository at tag v0.1.2 and goes to `crates/openshell-supervisor-process/src/skills`:

```
https://github.com/NVIDIA/OpenShell/tree/v0.1.2/crates/openshell-supervisor-process/src/skills
```